**Version requirement messages in Claude Code**

`Claude Code ... does not support this model; version ... or newer is required` is a request error stating that the selected model needs a more recent Claude Code release, and it names the required version. `Auto mode needs a newer version of Claude Code` says the same about auto mode. Two further request errors come from the organization: `Claude Code ... or later is required for your organization` and `Claude Code ... is older than the minimum version required by your organization's policy`. All four mean that the running version is too old for what is being asked of it.